Content moderation decisions need to be repeatable and explainable. Anthropic's cookbook "Content policy enforcement with Claude" assigns the verdict to code that never calls a model, so identical inputs always lead to an identical result, and each result carries a trace of the rules that fired and the reasons. The code takes the fields extracted from a submission and evaluates the policy rules on them. This component, roughly 200 lines of plain Python, is the cookbook's rule engine.